No second request was sent between the search and the answer when Claude Opus 5.6 handled a New York weather question in Anthropic's Claude Messages API streaming example. Claude introduced the lookup in block 0, called web search in block 1, got results in block 2 and began answering in block 3. Blocks continued up to index 17, the number on the final `content_block_stop`. The stream then finished with two events: `message_delta`, reporting `"stop_reason":"end_turn"`, and `message_stop`.